**Is it safe to bring clients back?**

After restarting a Docker Compose stack of self-hosted Claude Managed Agents to enable the Files API (preview), leave clients stopped until two things are confirmed. First, the server's startup test of the file store must have passed. Second, the sandbox service must have logged its message about session files. Run `docker compose logs sandbox` and look for `sessions get their files under /mnt/session`.